**Memo to IT operations: what adding our own key to Claude Enterprise commits us to**

We are considering customer-managed encryption keys (CMEK) for our Claude Enterprise organization. In this arrangement we hold the encryption key in our key management service (KMS), and Claude keeps just a record pointing to it. Removing that record and deleting the key are distinct actions. Four points affect your team.

**The decision is permanent.** On Claude Enterprise the key is added to the organization. From the time it takes effect, it protects newly written data, and it can't be removed or replaced. Within the organization there is no route to another key and no way to stop using CMEK. Colleagues who know Claude Platform may suggest creating a fresh workspace with a different key, or none, and shifting traffic to it. That option belongs to Claude Platform only.

**Rotation remains ours to schedule.** A permanent key doesn't mean permanent key material. We can rotate the material within the same key from our KMS at any interval we pick, and nobody has to touch Claude. Please leave the older key versions enabled after each rotation.

**KMS uptime becomes visible to staff.** Should Anthropic be unable to reach the key, during a KMS outage for instance, requests that store data under it might go through for up to 1 hour. Past that point they fail until the key is reachable again. On Claude Enterprise this covers messages in chat and in voice mode.

**Helpdesk timing.** Because of that window, complaints about failing chat messages could begin as much as an hour after a KMS incident starts.